Code w/ Claude SF 2026, Anthropic's developer conference in San Francisco, was where the company announced two changes to usage limits. Anthropic said it had doubled rate limits on Claude Code and raised API limits for Claude Opus. The stated goal was to let developers, startups, and enterprises build more reliably at scale. Anthropic's recap of May 12, 2026 reported both changes as live.